# Worked example: reading an RBACGroupMember object

An administrator in a Claude Enterprise organization, the only kind of organization with access to the RBAC Groups API, has called the Claude API's Add RBAC Group Member endpoint to add a colleague to a group. The API replied with HTTP 200 and this body:

```json
{
  "created_at": "2024-10-30T23:58:27.427722Z",
  "email": "user@example.com",
  "rbac_group_id": "rbac_group_012rppKaSVsmTo6NqRDXQXNF",
  "type": "rbac_group_member",
  "user_id": "user_01WxYzAbCdEfGhJkMnPqRsTu"
}
```

The body is an `RBACGroupMember` object, and its five fields answer four questions.

**What kind of object is it?** The `type` field gives the object type. For RBAC Group Members it is always `"rbac_group_member"`, whichever User or group is involved.

**Who was added?** Two fields describe the person. `user_id` holds the identifier `user_01WxYzAbCdEfGhJkMnPqRsTu`, and `email` holds the User's email, here `user@example.com`. The request names the User only by `user_id`, so the email in the reply gives the administrator a readable way to check the result.

**Which group?** `rbac_group_id` shows `rbac_group_012rppKaSVsmTo6NqRDXQXNF`.

**When?** `created_at` is a string in date-time format, an RFC 3339 timestamp. It records when the User was added to the RBAC Group, which in this reply is 30 October 2024 at 23:58:27.427722 UTC. The field describes the membership, so it should not be read as the creation time of the group or of the User.

The administrator can summarize the reply in one line: user@example.com joined group `rbac_group_012rppKaSVsmTo6NqRDXQXNF` at `2024-10-30T23:58:27.427722Z`.